The CA fingerprint of an MCP tunnel install in Claude Enterprise is a SHA-256 value written as 64 hexadecimal characters. CA stands for certificate authority. Printed on a given install of the tunnel stack, the fingerprint tells you which entry under **Certificates** on the tunnel's page belongs to that install. Printing it yourself applies from release 3.0.0 onward; for earlier releases, your Anthropic account team supplies the value.